An IT administrator, Dele, is reviewing a Claude Code plugin that a colleague wants to use. After the colleague approves access in a browser, Dele wants to know who holds the resulting credentials, whether the plugin can read them, and how they get removed.

Those credentials are OAuth tokens for an MCP (Model Context Protocol) server, and Claude Code stores them. The authentication reference in the plugin-dev toolkit's mcp-integration skill states four properties of that storage. The tokens are not accessible to plugins. They are encrypted at rest. They are refreshed automatically. They are cleared on sign-out.

By that account, the plugin Dele is reviewing cannot access the colleague's stored OAuth tokens, and signing out clears them. The reference makes these statements about tokens from the OAuth flow that Claude Code handles for SSE and HTTP servers.